Fatima maintains an email tool built on the Model Context Protocol (MCP). She hosts it at a public URL and also ships it as an npm package, and she has started drafting two separate listing files because she assumed each file could describe only one way to get the server.

One file is enough. In the MCP Registry, which is currently in preview, the `remotes` property, which lists hosted endpoints, can coexist with the `packages` property in the same `server.json`. A single listing then supports both remote and non-remote installation:

```json
{
  "$schema": "https://static.modelcontextprotocol.io/schemas/2025-12-11/server.schema.json",
  "name": "io.github.username/email-integration-mcp",
  "title": "Email Integration",
  "description": "Send emails and manage email accounts",
  "version": "1.0.0",
  "remotes": [
    {
      "type": "streamable-http",
      "url": "https://email.example.com/mcp"
    }
  ],
  "packages": [
    {
      "registryType": "npm",
      "identifier": "@example/email-integration-mcp",
      "version": "1.0.0",
      "transport": {
        "type": "stdio"
      }
    }
  ]
}
```

Fatima merges her two drafts into this form.